**Questions and answers on Anthropic's Claude Cowork deployment guide**

**What does "Deploying Claude across your organization" teach?**
It is a walkthrough for deploying Claude Cowork, Anthropic's desktop product for delegating work to Claude, across a business function. A reader learns where to begin, how to set up the structure of a pilot, and which best practices help in scaling what works.

**What problem does the guide start from?**
Its foreword describes a gap inside companies. For two years AI has appeared on every board agenda, the guide says, and engineers have become power users. Most other employees still use it the way they would use a chatbot: they put a question, receive an answer and then carry out the work themselves.

**What had changed for developers?**
According to Anthropic, workplace AI in 2024 meant a chat window. Claude Code arrived at the command line as an agent in 2025, and developers began handing over hours of work at a time.

**Can a team adapt Claude to its own work?**
The guide points to plugins, skills and commands, which it says make Claude more customizable and more capable.

**Whose experience does the guide draw on?**
Four Anthropic teams supply examples: finance, legal, sales and product. Customers with Claude Cowork in production supply others, including Thomson Reuters, Zapier and Jamf.

**Do those examples apply to other companies?**
Anthropic's position is that the use cases belong to Anthropic and other enterprises, while the best practices and patterns are general.